**Q: I went to record our workspace retention before zeroing it for a self-hosted Claude Managed Agents database restore, and it's already `0`. Do I just write down `0`?**

Only if `0` is your real setting. When it's a temporary `0`, such as one left by a pause, rollback or earlier restore, note the value from before that. If you can't find the value, note `0`, unless you're sure nobody set one.

The setting is `CMA_SANDBOX_WORKSPACE_KEEP` in `.env` or `dispatcher.retentionDays` in each sandbox values file. On a rollback, the old release's files can lack it or hold an older value, so read the newer release's `.env`, or run this for each release of the sandbox chart:

```
helm get values <release> --namespace <namespace>
```